Priya, a solo litigator, represented the same supplier last year and has just been hired for a new dispute. She wonders whether she can file the new case under the short name she used for the old, closed one.

In the litigation-legal plugin of Anthropic's claude-for-legal GitHub repository, that short name is a slug, a lowercase hyphenated label such as `zenith-renewal`. The `matter-workspace` skill keeps each matter in a folder named after its slug. When she runs `/litigation-legal:matter-workspace new <slug>`, the skill's first step tells Claude to confirm that the slug is not already present in either of two places:

```
matters/<slug>/
matters/_archived/<slug>/
```

Closed matters sit in the second location, so her old name still counts as taken. If the slug is reused, the skill has Claude ask her to pick a different one.